**Where's the event time in a Claude Managed Agents webhook? I searched inside `data` and found only a type and some IDs.**

Look one level up. The `created_at` field is at the top level of the envelope, beside `type` and `id`, and not inside `data`. It is a timestamp string:

```json
{
  "type": "event",
  "id": "whe_9d5c1f7e...",
  "created_at": "2026-03-18T14:05:22Z",
  "data": {
    "type": "session.status_idled",
    "id": "session_01XYZ...",
    "session_id": "session_01XYZ...",
    "organization_id": "8a3d2f1e-...",
    "workspace_id": "c7b0e4d9-..."
  }
}
```

Here `"2026-03-18T14:05:22Z"` is the moment the event occurred, meaning when the session became idle. It is not the moment Anthropic tried to deliver the webhook to your endpoint. If you need the time of the delivery attempt, read the `webhook-timestamp` request header.